**Expired by rule or deleted by you**

Some objects in a retired Amazon S3 bucket go away on a schedule, and others wait for you to act. In Enterprise Frontier Safeguards (EFS), the Claude Platform beta, expiry through the bucket's lifecycle rules is what removes Transcripts and Safety Cases that were written earlier. Deletion by you is what removes Sealed Safety Data, which is still in the bucket after you take away Anthropic's access to it.